Kwame maintains build infrastructure and has been tuning the Claude Code sandbox. Tired of approving a package registry's documentation pages, he adds the site to the sandbox's `allowedDomains` list. The permission prompts keep coming.

He edited the wrong list for this purpose. The prompts come from WebFetch, the tool Claude uses to look something up on a web page, and the sandbox's `allowedDomains` list doesn't approve fetches. Prompts continue until a WebFetch allow rule exists in a settings file:

```json
{
  "permissions": {
    "allow": ["WebFetch(domain:example.com)"]
  }
}
```

Selecting **Yes, and don't ask again for `<domain>`** when a prompt offers it approves the domain too. The relationship does run the other way: with a `domain:` allow rule, sandboxed Bash commands can also reach the domain, unless a setting such as the managed `allowManagedDomainsOnly` key makes sandboxing ignore the rule.